**Design note: restarts and cancellation in a client that uses MCP Tasks**

Our desktop client starts bulk imports on a Model Context Protocol server. Both sides have opted in to MCP Tasks, the extension in which the server returns a durable task handle for long-running work. This note records how we track, recover, and cancel those tasks.

**Storage.** We write each `taskId` to durable storage. MCP clients that use Tasks must persist task IDs, because that is what allows polling to resume after a crash or restart.

**Tracking.** Polling is the default in MCP Tasks, so we implement it first. For servers that support task notifications, we may rely on those instead. We opt in through `subscriptions/listen`, and the server pushes `notifications/tasks` messages. Since each message carries the task's full state, we do not send an extra `tasks/get` after receiving one.

**Recovery.** On startup we load the stored IDs and call `tasks/get` for each. The server replies to every poll with the current task state. An import that finished while we were down comes back as `completed` with its `result` field, and one that hit an error comes back as `failed` with its `error` field.

**Cancellation.** The Cancel button sends `tasks/cancel`. The server's acknowledgment is an empty result, and we do not read it as proof that the import stopped. Cancellation is cooperative: servers honor it when possible, yet the task can still finish in a terminal status other than `cancelled`. The interface therefore shows "cancel requested" and keeps tracking until the task reports `completed`, `failed`, or `cancelled`.